**I've never used Pinecone before and just added its plugin to Claude Code. Is there some kind of guided starting point?**

Yes, the quickstart slash command serves that purpose. In Claude Code, run:

```
/pinecone:quickstart
```

This command in the Pinecone plugin does three things: it generates AGENTS.md files, initializes Python projects, and walks you through a Python tutorial. One condition applies to the plugin as a whole. It needs a Pinecone API key set as the `PINECONE_API_KEY` environment variable before Claude Code is started, so put the key in place first and then launch Claude Code and run the command.